# Code Review: An MCP Request Without `_meta`

A developer building a Model Context Protocol (MCP) client for protocol version `2026-07-28` submitted this first message:

```json
{
  "jsonrpc": "2.0",
  "id": 1,
  "method": "server/discover",
  "params": {}
}
```

**What is right.** The envelope is JSON-RPC 2.0, the RPC protocol under MCP's data layer. That layer fixes the schema and semantics between clients and servers and defines how servers share context with clients. Opening with `server/discover` is also sound: every server must implement it to advertise supported versions and capabilities, and a client may send it before anything else.

**What must change.** The `_meta` field is missing. MCP is stateless, meaning that each request holds everything needed to process it and the server infers nothing from earlier ones. Every request therefore carries the protocol version and the capabilities (supported features and operations) relevant to it. The client should identify itself there as well, unless configured not to.

```json
{
  "jsonrpc": "2.0",
  "id": 1,
  "method": "server/discover",
  "params": {
    "_meta": {
      "io.modelcontextprotocol/protocolVersion": "2026-07-28",
      "io.modelcontextprotocol/clientInfo": {
        "name": "example-client",
        "version": "1.0.0"
      },
      "io.modelcontextprotocol/clientCapabilities": {
        "elicitation": {}
      }
    }
  }
}
```

**A related trap.** Adding `_meta` to the discovery call alone would not be enough. A later request such as `tools/list` needs its own copy, since the server does not carry values forward from discovery.

**Message flow to keep in mind.** Clients send requests and servers answer them. Notifications serve cases where no response is required. When a server needs input from the client, it uses the Multi Round-Trip Requests pattern, which is how elicitation (asking the user for information or confirmation, the capability declared above) is delivered.